**Are there cases where leaving Claude's prompt cache on its default lifetime is simply the correct call?**

Two, on any Claude model. The first is turns arriving seconds apart. In Anthropic's no-pause runs, the 5-minute default came in about 19% below the 1-hour setting on Claude Sonnet 5.5, and about 15% to 18% below it on Claude Opus 5.5.

The second is the opposite extreme: very long absences. If about 60% or more of your pauses longer than 5 minutes also stretch beyond an hour, keep the default. A gap of over an hour expires both durations, and the 1-hour setting then re-writes the prefix at 2x the input price, against 1.25x for the 5-minute cache.